# Timeline of a `/hookify` Run With No Argument

This sequence traces the four steps of the `/hookify` command, from the hookify plugin for Claude Code, when the user types the command alone and the rules come from the conversation.

**Step 1: gather behavior information.** Claude calls the Task tool with `"subagent_type": "general-purpose"` to start the conversation analysis. The agent reads the user's messages and looks for four things: direct requests to avoid something ("don't do X"), corrections or reversions of what Claude did, frustrated reactions ("I didn't ask for that"), and problems that came up repeatedly. Its attention stays on the last 20-30 messages, and it goes further back only when explicitly asked. Each finding comes back with five fields:

- `category`: the type of issue
- `tool`: the tool involved
- `pattern`: a regex or literal pattern to match
- `context`: what happened
- `severity`: high, medium or low

**Step 2: present findings.** Using AskUserQuestion, Claude asks three questions. A multi-select headed "Create Rules" offers up to 4 detected behaviors. For every behavior selected, the user picks "Just warn" or "Block operation". The user then sees the detected patterns and may refine them or add others.

**Step 3: generate rule files.** Each confirmed behavior becomes one markdown rule file.

**Step 4: create files and confirm.** Once the files are written, Claude reports their paths along with what each rule triggers on, and then lists the files to check that they are in the right location.